**Q: 503 on Claude Tag channel removal. Did it half-delete the channel, or can I retry?**

You can retry, because nothing was removed. In the Claude Tag API (beta, Claude Enterprise organizations only), removing a Slack channel usually requires Claude to be off there. When the API can't read the settings that it needs to check whether Claude is on, it returns `503` and leaves the channel in place. Send the same request again.

Treat this differently from the `400` results, which call for another action. For example, `400` with `slack_channel_enabled` means that Claude is on, and you need to turn it off on the channel itself before the removal can go through.